Kenji, an operations analyst at a furniture maker, assumed he had to pick one Claude tool per project. He had Claude Cowork pull shipping data into a spreadsheet model, then noticed one warehouse with a strange figure and began describing the cell's location in a new message.

Most real work uses both Claude Cowork and Claude in Microsoft 365, the add-in inside Word, Excel, PowerPoint and Outlook. The two hand off cleanly because the file is the same file in both cases. Kenji can open the model that Cowork produced in Excel and ask Claude there to investigate the outlier he spotted. Presentations follow the same pattern: Cowork builds the first draft of the deck, and he opens it in PowerPoint and refines it with Claude in the slide.